**Q: Secrets needed for the riv2025-long-horizon-coding-agent-demo workflows?**

Three. LEARNINGS.md in Anthropic's archived `anthropics/riv2025-long-horizon-coding-agent-demo` repository, which was built for the AWS re:Invent 2025 demo, names these as the required secrets for its GitHub Actions workflows:

```
AWS_ACCESS_KEY_ID
AWS_SECRET_ACCESS_KEY
AWS_AGENTCORE_ROLE_ARN
```

They are listed apart from the repository variables that the workflows also need, such as `AWS_REGION`, `AWS_ACCOUNT_ID` and `AGENTCORE_AGENT_ID`. Workflows reference secrets through `${{ secrets.* }}` and variables through `${{ vars.* }}`, so a new fork needs both sets in place before all five workflow files can work.